**Q: I've used the same Claude API key for ages and nothing bad has happened. I assumed you only replace a key after a leak. Am I missing something?**

You are missing routine rotation. Anthropic recommends rotating Claude API keys regularly on a consistent schedule, and not only after an incident. Every 90 days is the example interval that it gives.

Rotating means creating new keys and deactivating the old ones. The routine helps minimize the potential risk if a key is ever compromised. Pick an interval, such as those 90 days, and keep to it.